Two identical support tickets appeared in the help desk after a customer-success manager approved a sign-in prompt. Rafael, who maintains the agent, checked the event list and saw only one tool call recorded.

That matches how Claude Managed Agents on Amazon Bedrock (beta header `managed-agents-2026-04-01`) handles an MCP elicitation, which is an MCP server's request for a person to act before a tool call can finish. Once the application answers with a `user.mcp_elicitation_response` of type `accept`, the service repeats the MCP tool call with the same input. It writes no second `agent.mcp_tool_use` event for the repeat. If the first call had already changed something, such as creating the ticket, that change can happen twice.

Rafael therefore cannot count `agent.mcp_tool_use` events to learn how often the tool ran after an `accept`.